A user who wants Claude to call an API with a key, without Claude seeing that key, can store the key on a Claude Code cloud environment. The stored item may be an API key or a token, and every session running in that environment can make use of it. Anthropic's changelog announced this feature under the name network secrets for Claude Code.